**Q: I've heard Outtake's cyber agent often keeps going even when one of its tools breaks mid-investigation. Is that true?**

Yes, according to Jack Hayford, engineering lead for Outtake's agent platform. In Anthropic's July 22, 2026 article on the Recon Agent, Outtake's autonomous cyber investigator built on Claude, he called giving an agent powerful open-ended tools such as a filesystem and bash "a huge step change." His team observed plenty of cases where a tool was failing, from a network hiccup for example, and the agent found the right workaround and still reached a successful outcome. Hayford credited two things: the rest of the harness (the surrounding memory, tools, skills and guardrails) was strong enough, and it left the agent room to improvise with those open-ended tools.